**`Bash` in `--allowedTools`**

`Bash` is the Claude Code tool for shell commands. When it is listed in `--allowedTools`, the flag that approves tools ahead of time for a `claude -p` run, Claude can run most shell commands without asking. In two permission modes, auto mode and plan mode, a classifier model can still review those commands first.

```bash
claude -p "Run the test suite and fix any failures" \
  --allowedTools "Bash,Read,Edit,Write"
```